**Worked example: titling an Income Statement tab in Office JS**

Suppose Claude is running inside Excel as an Office Add-in and follows the 3-statement-model skill from Anthropic's anthropics/financial-services repository. The task is a merged title across A1:G1, followed by a projection formula.

**Reaching the tab.** The skill navigates between tabs with `context.workbook.worksheets.getItem(...)`.

**The failing order.** Merging first with `.merge()` and then assigning `.values` to the merged range throws `InvalidArgument`. According to the skill, the cause is that the range still reports its pre-merge dimensions.

**The working order.** The text goes into the top-left cell alone, and only then is the full range merged and formatted:

```javascript
ws.getRange("A1").values = [["INCOME STATEMENT"]];
const h = ws.getRange("A1:G1");
h.merge();
h.format.fill.color = "#1F4E79";
```

**The color.** `#1F4E79` is the dark blue fill that the default palette assigns to section headers (IS, BS and CF titles), paired with white bold font. Column headers such as FY2024A or FY2025E would take light blue `#D9E1F2` with black bold font, and check rows and key totals would take medium blue `#BDD7EE` with black bold font. Those are the three blues in a minimal set of fills that also has one grey and white, and that excludes green, yellow, orange and multiple accent colors. If the template had its own scheme, or the user asked for something else, the default would not apply.

**The projection.** A derived cell is never written with `range.values`. It receives a formula:

```javascript
range.formulas = [["=D14*(1+Assumptions!$B$5)"]]
```

Excel computes this natively, so no separate recalculation step follows.